A follow-up Messages API request can hit Claude's web search limit before making many searches of its own. This happens when the request continues an existing turn, either by picking up after `pause_turn` or by ending in a message made solely of `tool_result` blocks. Direct searches from the preceding requests have already been tallied, while those run from code execution via dynamic filtering are not carried over. The shared allowance is the web search tool's `max_uses` value.